**Q: I have a 10 MiB log file that my Claude Code mod needs to look through. Can `$.fs.read` handle something that big?**

Not in a single read. `$.fs.read` and `$.fs.write` are both limited to 4 MiB for one file. On Claude Code v2.1.326 or later, though, you can read a larger file in parts with `$.fs.read(path, { offset, length })`. Both `offset` and `length` are in bytes.

This call reads the second MiB of the file at `path`:

```js
$.fs.read(path, { offset: 1048576, length: 1048576 })
```

Repeat the call with a growing `offset` to work through your 10 MiB log. Reading in parts applies to `$.fs.read`; the limit for `$.fs.write` is 4 MiB for one file.